`/review` is the code review command of the engineering plugin in Anthropic's `anthropics/knowledge-work-plugins` repository. It returns a structured review that covers four areas: security, performance, correctness and style. The code can be supplied in three ways, by sharing a link to a pull request (PR), by pasting a diff, or by pointing to files. With a PR link, the call looks like this:

```
/review https://github.com/org/repo/pull/123
```